**Recording messages from a Ruby MCP server without touching stdout**

To log progress from a Model Context Protocol server written in Ruby, direct the messages to stderr or to a file through a logging library. That keeps stdout clean, which matters for STDIO-based servers because stdout writes break them. The code below contrasts the wrong call with the right one, which uses Ruby's `Logger` class from the `logger` library pointed at `$stderr`:

```ruby
# Bad (STDIO)
puts "Processing request"

# Good (STDIO)
require "logger"
logger = Logger.new($stderr)
logger.info("Processing request")
```